The two Claude Models on Google Cloud platforms overlap on fast mode, Claude's faster inference configuration, without matching:

| Platform | Messages API | Managed Agents |
| --- | --- | --- |
| Anthropic managed | Claude Fable 5.2, Claude Mythos 5.2, Claude Opus 5.6, Claude Opus 5.5 | Claude Opus 5.6, Claude Opus 5.5 |
| Google managed | Claude Fable 5.2, Claude Mythos 5.2, Claude Opus 5.6 | Not listed |

Three Messages API models are shared. Claude Opus 5.5 and Managed Agents support are what the Anthropic managed platform adds.